**The server card switch in MCP Inspector version 2**

The switch on the server's card is the first control to use in version 2 of the MCP Inspector, the browser-based testing tool included in the Python SDK for the Model Context Protocol (MCP). Turning it on starts the MCP server and connects the inspector to it. The server's status then changes from "Disconnected" to "Connected". Version 1 of the inspector looks different.